**Q: Remote MCP server needs a tenant ID header besides the normal sign-in. Possible in Claude?**

Yes. While adding the server as a custom connector in Claude, look under Other options and click "Add extra header." That control is for other headers the server needs, and a tenant ID is one example. In the setup flow it comes after you enter the server URL, check the name, and settle the sign-in method, and before you click "Add." It's available when you add a connector on an individual Pro or Max plan, and when one is added for a Team or Enterprise organization in Organization settings > Connectors. Add the header during setup, since editing a custom connector later means removing it and re-adding it.